`workflow_run.error` without a run behind it is how Claude Managed Agents (beta) reports a dynamic workflow that the server refused at the start. The published limits (threads at once, threads over a run's life, run lifetime, runs open per session) are not the complete set, because the server also limits workflows in other ways. When it turns a workflow down at the start, this event is sent and no run is created.